**Turn five went out without the customer's ID**

Imagine four turns of a Claude API conversation sent with an end customer's ID, then a fifth through a code path that forgets it. The API can discard the thinking blocks, the model's recorded reasoning, from the earlier turns, handling them like blocks from another account. The fifth answer is then produced without that reasoning. The same can happen if the ID first appears midway or is swapped for a different one. This applies when the ID belongs to a `passthrough` user profile, so send that ID in `anthropic-user-profile-id` from the first request to the last.